Every Monday, Delphine spends her morning at a three-person agency assembling client updates by hand. During the rest of the week she tries to catch money leaking from campaigns before a client notices it.

Both jobs appear in the Claude marketplace listing for the Supermetrics Ads & Marketing Analytics plugin. The listing offers weekly reports, daily checks, audits and alerts. The subjects it names for them are ROAS (return on ad spend), search terms, wasted spend, budget pacing and ad fatigue. It also offers agency client reports, dashboards and campaign management.

Delphine's Monday task corresponds to the weekly reports and agency client reports, while her weekday monitoring corresponds to the daily checks and alerts on wasted spend. One condition applies to the campaign management side: the listing says analysis is read-only and that changes need the user's OK.